**Managing Asana work from Claude Code**

To create and manage tasks, search projects, change assignments or follow progress in Asana from within Claude Code, a connection to Asana's own server is used. That server is Asana's V2 MCP server, where MCP stands for Model Context Protocol, and it is reached at `https://mcp.asana.com/v2/mcp`. The project management integration that links Claude Code to it appears in the Claude plugin marketplace under the name Asana.